# How to check Claude Code's MCP connection features against your version

MCP servers supply extra tools to Claude Code, and several connection features arrived in specific 2025 releases. Begin by finding the installed version:

```bash
claude --version
```

**Load servers from more than one file.** Version 1.0.73 (August 11, 2025) added support for several MCP config files after a single `--mcp-config` flag:

```bash
claude --mcp-config file1.json file2.json
```

**Back out of a sign-in.** Some MCP servers authenticate through OAuth. The same 1.0.73 release let users press Esc to cancel an OAuth authentication flow that they did not want to finish.

**Confirm the token refresh behavior.** Version 1.0.110 (September 10, 2025) made MCP OAuth tokens refresh proactively, before they expired. An installation older than 1.0.110 predates that change.

**Supply headers that are not fixed.** Dynamic headers for MCP servers arrived in 1.0.119 (September 19, 2025) through a configuration named `headersHelper`. This is the name to look for when a server's headers have to be produced dynamically.

**Exempt hosts from a proxy.** Version 1.0.93 (August 26, 2025) added support for the `NO_PROXY` environment variable, which bypassed the proxy for specified hostnames and IPs. It was a general Claude Code networking addition, not an MCP setting. That release also gave Windows users the alt + v shortcut for pasting clipboard images.

Of these releases, 1.0.119 is the latest, so a setup that relies on every item above needs at least that version.